**`awsCredentialExport` for Claude Code on Bedrock**

`awsCredentialExport` changed behavior for Bedrock users in Claude Code 2.1.141 (May 13, 2026). Once configured, it always ran. Earlier versions had skipped it whenever ambient AWS credentials, meaning those already available in the environment, resolved. The change fixed authentication for cross-account access.